After a week of asking colleagues, a staff accountant has finished writing an owner's name beside each address in her spreadsheet. Now she wants those names inside TRES Finance.

She is at Step 7, Import Contacts, of the `tres-onboarding` skill in the TRES Finance plugin for Claude Code. Claude invokes the `tres-import-contacts` skill, which reads her labeled contacts file and imports the address-to-name mappings into the TRES address book.

This step is the return half of a pair. Step 6 exported the entity's unidentified external addresses as an XLSX workbook for her to label, and Step 7 brings the result back in. When the import is done, Claude moves to the last step of onboarding, which sets up rollup rules for any high-volume wallets.